**During setup of Claude Models on Google Cloud (Anthropic managed) I entered a contact email. Is that now my login for the Claude Console?**

No. Anthropic uses that address for setup and service notices, and you can't sign in to this Anthropic organization with an email address. The way in starts in the Google Cloud console: go to the Claude page and click **Open Claude Console**. Google Cloud IAM controls who gets through. Of the three predefined roles (`roles/claude.viewer`, `roles/claude.user` and `roles/claude.admin`), only `roles/claude.admin`, granted on the project, lets you open the Claude Console. Google might show a consent screen asking you to allow the Claude Console along the way.